**Reviewer's checklist: inspecting a member-owned Claude Enterprise plugin**

Use this list when examining a plugin whose `owner.type` is `user`, meaning that it lives in one member's personal marketplace. The Plugins API is limited to Claude Enterprise organizations and needs an Enterprise Admin API key. Reads accept `read:plugins`, and a delete needs `write:plugins`.

1. **Find the plugin, even if its owner has left.** Removing someone from the organization leaves their plugins in the inventory under their `user_id`, and the `owner_user_id` filter still returns them.

2. **List what it contains.** A plugin can combine skills, commands, agents, hooks, MCP servers and CLIs in any combination, so check for all six types.

3. **Look closely at the parts that act beyond the prompt.** An MCP server links Claude to another system's tools and data through the Model Context Protocol. A CLI is a command-line program that Claude is permitted to run. An agent takes over part of a task under its own instructions.

4. **Download the files.** The API permits this for member-owned plugins:

```
GET /v1/organizations/plugins/{plugin_id}/versions/{version}/content
```

5. **Do not plan to patch it or roll it back.** Uploading a version or choosing the served version (the one members receive) returns `403`. Only the owner can pick the served version, and does so in claude.ai.

6. **Delete it yourself if it must go.** `DELETE /v1/organizations/plugins/{plugin_id}` works when the marketplace source is `manual`, meaning uploaded rather than synchronized from Git. Waiting for the account to be deleted is unreliable, because the plugin can stay in the inventory afterward.